A 404 response when asking Anthropic's Plugins API which members a Plugin is for can come from the Plugin's ownership. Member-owned Plugins use shares, while installation settings belong to organization-owned Plugins. A Claude Enterprise administrator who puts a member-owned Plugin's ID into `GET /v1/organizations/plugins/{plugin_id}/installation_settings` therefore receives a 404. That path is the List Plugin Installation Settings endpoint, and it is meant for Plugins that the organization owns.